**Code Review for Claude Code: no approvals, no blocks**

Code Review for Claude Code comments on GitHub pull requests, but it doesn't approve them and it doesn't block them. Its output is a set of inline findings, or a short confirmation comment when it finds nothing. Because the review carries no approval or block, a team's existing review workflows stay intact. Availability covers Team and Enterprise plans and excludes organizations with zero data retention enabled.